Spotting periods when many of a portfolio's bonds mature together is one goal of the cashflow step in the partner-built LSEG Financial Analytics Plugin's portfolio review. Claude is instructed to project cashflows holding by holding, aggregate them by quarter into a cashflow waterfall, and flag concentrated maturities. The projections come from calling `yieldbook_cashflow` on each bond, as laid out in the `/review-fi-portfolio` command.